**Picking a way to automate repeat work with Claude Code**

Nadia leads a small platform team and has four chores she keeps starting by hand. Claude Code offers a spectrum of automation, and each chore lands at a different point on it.

Her nightly code check fits a cloud scheduled task (formerly called a routine, and in research preview), which runs on Anthropic's managed infrastructure with nothing to build or host. This is the default for repeat work. The job that pipes data through her own script fits headless mode, `claude -p`. Her CI job, which needs the same setup on every machine, adds `--bare`. The feature that belongs inside her company's product calls for the Agent SDK, a TypeScript or Python library.

The recommended order is to start with cloud scheduled tasks and move down the spectrum only when a job needs the extra control.